**Moving a Claude script from a laptop into CI**

*I ran `ant auth login` on my machine and my Claude API script works. Should the CI pipeline just run that same command?*

No, pick the method by where the code runs. Signing in with the CLI is the route for your own computer:

```bash
ant auth login
```

In CI, or on a server that has an identity provider, use Workload Identity Federation instead. Your script doesn't have to adopt an SDK in either place, because each route can give you an access token for a direct HTTP request. That token travels in the `Authorization` header as `Bearer <token>`. For environments that match neither description, the Claude API offers other methods, such as a Developer API key.